A small agency builds a recipe assistant for one client and a tenant helpdesk bot for another. Both projects draw on one pile of Claude API keys, tracked in a spreadsheet, and the founder is considering a second account just to keep them apart.

Workspaces on Claude Platform solve this inside a single organization. A workspace is a way to organize API usage so that projects, environments, or teams stay separate while billing and administration remain centralized.

The agency creates one additional workspace for the recipe assistant and another for the helpdesk bot. Each additional workspace can be assigned its own members, service accounts, Developer API keys, and resource limits. An organization admin does the creating, since only organization admins can create workspaces. The same approach could split staging from production, with billing still handled centrally for the organization.